**MCP Logging: implementation considerations**

MCP Logging, the Model Context Protocol feature for server-to-client log messages (deprecated as of protocol version `2026-07-28`), sets recommendations for servers and options for clients. Servers SHOULD rate limit log messages, include relevant context in the `data` field, use consistent logger names, and remove sensitive information. Clients MAY present log messages in the UI, implement log filtering or search, display severity visually, and persist log messages.